**Code review: a TypeScript tracing subclass for a Claude browser driver**

The change under review adds timing logs to `MyBrowser`, a driver for the browser toolset in the Anthropic TypeScript SDK (beta). A driver operates the browser for Claude, and its members are the actions Claude can call. This `MyBrowser` serves three members, and `log` is the project's logger.

```typescript
import type { BetaToolsetCallContext } from "@anthropic-ai/sdk/helpers/beta/toolsets";
import type {
  BetaBrowserMemberInput,
  BetaBrowserMemberName
} from "@anthropic-ai/sdk/resources/beta";

class TracedBrowser extends MyBrowser {
  protected override async execute(
    ctx: BetaToolsetCallContext,
    name: BetaBrowserMemberName,
    input: BetaBrowserMemberInput
  ) {
    const started = performance.now();
    const result = await super.execute(ctx, name, input);
    log.info(`${ctx.toolUse?.id ?? "-"} ${name} ${Math.round(performance.now() - started)}ms`);
    return result;
  }
}
```

**Imports: approved.** `BetaToolsetCallContext` comes from `@anthropic-ai/sdk/helpers/beta/toolsets`, while `BetaBrowserMemberName` and `BetaBrowserMemberInput` come from `@anthropic-ai/sdk/resources/beta`.

**Hook structure: approved.** The method is a `protected override async execute` that awaits `super.execute(ctx, name, input)`. Lines ahead of that call could modify `input`, and lines behind it could modify `result`, although this version only measures time. Reading the call ID with `ctx.toolUse?.id` copes with a missing `toolUse`.

**Offered members: change requested.** As soon as a class overrides `execute`, the SDK counts every member as implemented. Claude is then offered every member that is on by default, so `TracedBrowser` advertises actions that the three-member parent cannot serve. Before this class is used, its constructor call must turn those members off. The `configs` option takes per-member settings, in the form `{ configs: { navigate: { enabled: false } } }`, and only members being changed need an entry. Add an `enabled: false` entry for each default-on member that `MyBrowser` lacks.